After security has signed off, the employees left outside a Claude Enterprise pilot still need access to unified Claude, where chat and Cowork are one experience. They should hear about it ahead of time, so the announcement goes out a few days early. The admin then finishes the rollout by granting the remaining roles the setting named "Chat and Cowork unified".